**Stay signed in** is the button on the warning that the Claude for Government web portal shows when a browser session is close to its idle timeout, and selecting it lets the user keep working. The portal also warns when the maximum session length is near, but that warning has no such button, so changes must be saved before the session ends. After expiry, selecting **Reload** and signing in brings back the page the user was on.